**Q: If I give Anthropic a customer's details while setting up a user profile on the Claude API, do those details end up baked into the identifier I get back?**

They don't. A Claude API user profile stands for one end customer, meaning one customer who uses Claude through your product or platform. When you create the profile, Anthropic assigns it an opaque ID, and that ID holds none of the details you provided about the customer. You then send this ID with every request you make for that end customer, which lets Anthropic tell their API traffic apart from your own usage and from the traffic of your other end customers.